**If I list our organization's plugins, am I seeing what people actually get, or the latest upload?**

You see what members get. In the Claude Enterprise Plugins API, a plugin object represents a plugin in one of your organization's marketplaces or in a member's personal marketplace. Six fields describe its served version, meaning the version delivered to members: `display_name`, `description`, `manifest_version`, `content_scan`, `components`, and `reach`. The value of `reach` is `contained`, `privileged`, `remote`, or `null`. A single list call therefore covers what is being served. With the Python SDK:

```python
client = anthropic.Anthropic()

plugins = client.organization.plugins.list(owner_type="organization", limit=20)
for plugin in plugins:
    print(f"{plugin.id}: {plugin.name}")
```

The `owner_type` filter here limits the results to organization-owned plugins. Listing requires an Enterprise Admin API key with the `read:plugins` scope.